**One recommendation says just "medium", with no figures at all. Is the report unfinished?**

*I expected a number I could paste into a ticket for our Claude API service.*

The missing number is deliberate. If the live documentation page for a latency change couldn't be fetched and no stored reference covers it either, there is nothing reliable to quote, so no figures are given. The change is ranked only by relative size: largest, medium or small.

That ranking lets you order the candidates without an estimate passing for a measurement. Prices and limits can be added once the live page loads, while seconds come only from timing the change.